**Always present or loaded on request in Claude Code**

Some instructions need to be in front of Claude in every Claude Code conversation, while others matter only when a certain kind of request comes up. The first kind goes in the CLAUDE.md file, which is always loaded. The second kind suits a skill, a set of task-specific instructions that Claude Code brings into the conversation on demand, once Claude has matched a request to it.